"Fix only the part at fault" is the method for repairing a single tool-use failure with the Claude Messages API. A tool definition has four parts: `name`, `description`, `input_schema` and the optional `input_examples`. The developer finds the part that's at fault, changes only that part, and reruns the eval, which is a fixed set of test questions with known right answers that is run against Claude and scored.